**Changing a Bundle's read-only repositories while write access stays put**

Omitting a list from the body leaves it untouched, so this request replaces only the read-only entries of a Claude Tag Bundle:

```json
{"read_only_repositories": ["acme/docs", "acme/handbook"]}
```

Reordering those names, changing their letter case, or repeating one makes no difference to the result. An empty list or `null` in the same field would clear it. Running sessions pick up the change after a delay rather than at once. These rules belong to Update Bundle Repositories in the Claude Tag API, available in beta to Claude Enterprise organizations and no others.